# Glossary for developers adding sign-up with Claude to a connector

Signing in with Claude is a Beta Service, and parameters can change during the beta. These terms describe what a connector's authorization server handles.

**Claude's request.** The authorization request that Claude sends to your server to ask for access to a person's account. After a click on **Continue with Claude**, it looks like this:

```text
https://auth.example.com/authorize?response_type=code&client_id=CLAUDE_CLIENT_ID&...&idp_hint=claude
```

**`CLAUDE_CLIENT_ID`.** A placeholder for the client ID that your server uses for Claude. Don't confuse it with your OAuth app's client ID.

**`idp_hint=claude`.** A parameter asking you to sign the person in with Claude and skip your login form. Anyone can add it to a URL, so it is evidence of nothing about the person or the client.

**Login page.** What a logged-out person sees when the hint is absent. Some people never get Claude's dialog box, so the page must keep working. Its Claude button starts the sign-in request, and other logins lead to the permission screen.

**Sign-in request.** Your request to `auth.claude.com` asking who the person is. In the connector flow it departs from the standard version in five ways:

1. The redirect URI points to your authorization server.
2. `state` is the random value under which you saved Claude's request, replacing the one that Anthropic's sign-in sample creates.
3. The `nonce` and code verifier are stored under that random value.
4. No value from Claude's request is reused.
5. `scope` leaves out `offline_access`.

**Permission screen.** The page where a person allows an OAuth client to access their account with you. It is always shown, because the client might not be Claude. It displays the client's name, the host of the client's `redirect_uri`, and the email address of the person's account with you.